**A read-only spend limit for Console organizations**

PHP code that works with spend limits for a Console organization can receive one that can be read but not modified. It represents the organization's usage-tier spend cap. Anthropic's PHP SDK (`anthropics/anthropic-sdk-php`) started returning the cap in this form on 2026-10-15, with the release of version 0.59.0.